Creation and use of an end customer's user profile happen in different places for one Google Cloud offering. The profile comes from an organization on the Claude API, unless you opt to create it on Claude Platform on AWS (whose profiles don't always report restrictions or bans). Each request to Claude then names that profile outside the body, through the `anthropic-user-profile-id` header. The offering that works this way is Claude Models on Google Cloud (Google managed).